# Worked example: moving one directory to Claude Opus 5.5

A team has Java code under `src/` that calls the Messages API with Claude Opus 4.8. They want that directory on Claude Opus 5.5 and the rest of the repository untouched. In Claude Code they use the `migrate` subcommand of the bundled `claude-api` skill and put the scope in the prompt:

```text
/claude-api migrate everything under src/ to Claude Opus 5.5
```

Before touching anything, the skill labels every file as a caller, a model definer, or an opaque string reference. The ID swap covers typed SDK constants, so `Model.CLAUDE_OPUS_4_8` turns into `Model.CLAUDE_OPUS_5_5`.

Next comes beta cleanup. Headers that the target model doesn't require are dropped (`interleaved-thinking-2025-05-14`, `effort-2025-11-24` and `fine-grained-tool-streaming-2025-05-14` are examples of headers this step removes), and calls return to the non-beta method. The Java row below is the team's case:

| SDK | Beta call | Replacement |
| --- | --- | --- |
| Java | `client.beta().messages().create()` | `client.messages().create()` |
| Go | `client.Beta.Messages.New()` | `client.Messages.New()` |
| C# | `client.Beta.Messages.Create()` | `client.Messages.Create()` |
| PHP | `$client->beta->messages->create()` | `$client->messages->create()` |

The response handler gains a check for `stop_reason: "refusal"` that runs before content is read. Any fallback code built on earlier preview shapes is brought up to date.

Claude Opus 5.5 is also among the targets that receive fallback setup, along with Claude Opus 5.6 and 5, Claude Fable 5.2, 5.1 and 5, and Claude Sonnet 5.6 and 5.5. The skill therefore adds a retry for refused requests, using server-side fallback (typically `fallbacks: "default"`), the SDK middleware, or a fallback credit.